**How many people use L'Oréal's internal AI platform?**

The Claude Platform case study on L'Oréal gives three counts of unique users for the company's internal AI platform, across which Claude was deployed: 15,000 daily, 33,000 weekly and 44,000 monthly. Those users generated 2.5 million messages per month. The message total needs one qualification, because it was counted across multiple models on the platform and so is not a figure for Claude alone. The case study describes these numbers as broad adoption of the platform.